My guess is that when Mercado Libre's code output jumped after adopting Claude Code, quality slipped and rollbacks went up. Is that what happened?

No, Anthropic's case study reports the opposite. In Q2 2026, Mercado Libre's code submissions rose 110% year over year, merged code rose more than 100%, and deployments rose nearly 75%. Over the same period quality improved, with rollbacks down year over year. These are figures from Anthropic's case study of the company's Claude Code rollout, and they compare Q2 2026 with the same quarter a year earlier.